**Q: I've been estimating our Claude for Government costs from the input and output token counts in Analytics, and my total comes out under the estimated spend shown. Which one is off?**

Your token-based total is missing something. On the **Analytics** page, estimated spend includes input that was stored or reused through prompt caching, while the input token figure leaves that input out. Token counts alone therefore understate cost.

For a cost picture, read the estimated spend figure directly instead of deriving one from tokens. It appears below the **Usage** divider in the **Self-managed tiers** view, for the time window you select. The **Anthropic-managed tiers** view does not show spend.